Granting verification access is the part of linking a cloud account that gives Anthropic read access to your cloud. Organizations link an AWS account, Google Cloud project, or Azure subscription so that their approved Anthropic programs can apply where they use Claude. The read access differs by cloud, so what it covers on AWS shouldn't be assumed to match Google Cloud or Azure. You can remove the access later.